**Clues in a type definition: reading Anthropic Go SDK response structs in your editor**

Jumping to the definition of a response type in the Anthropic Go SDK tells you how to read it. Four clues are worth recognizing. The animal types named here are illustrations.

**Clue: `api:"nullable"`.** A `Name string` field tagged `json:"name" api:"nullable"` can receive `null` from the Claude API. It remains a plain string and reads as `""` in that case.

**Clue: a `JSON` struct tagged `json:"-"`.** This is metadata, with a `respjson.Field` for each property. Decode `{"owners": 1, "name": null}` into a struct `res` with `Name`, `Owners` and `Age`: `res.JSON.Owners.Valid()` is true and its `.Raw()` is `"1"`. The other two are invalid for different reasons. `Name` was sent as null, so its raw value equals `respjson.Null` (`"null"`). `Age` was never sent, so its raw value equals `respjson.Omitted` (`""`).

**Clue: `ExtraFields map[string]respjson.Field`.** Response properties that the struct doesn't declare are stored here, which helps with API features newer than the SDK:

```go
body := res.JSON.ExtraFields["my_unexpected_field"].Raw()
```

**Clue: fields that belong to different shapes.** A struct listing `Owner`, `DogBreed` and `CatBreed` together is a response union, flattened from its `Dog` and `Cat` variants. Any fields that start with `Of` and carry `json:"...,inline"` hold the union's primitive values. To get one variant, call its `.AsFooVariant()` method, or use `.AsAny()` where it exists. Message content blocks work this way:

```go
for _, block := range message.Content {
	if textBlock, ok := block.AsAny().(anthropic.TextBlock); ok {
		fmt.Println(textBlock.Text)
	}
}
```

`.AsAny()` also fits a Go type switch with a `default` case for unexpected types.